File operations in the Claude Files API (upload, list and delete) are free. In the TypeScript SDK these are `client.files.upload()`, `client.files.list()` and `client.files.delete()`, available from SDK 0.119.0 with no beta header. Charges arise when a file's content is used in a Messages API request, where it is billed as input tokens. Amazon Bedrock and Google Vertex AI don't have the Files API.

```typescript
import Anthropic from "@anthropic-ai/sdk";

const client = new Anthropic();
for await (const f of client.files.list()) console.log(f.id); // free
await client.files.delete("file_011CNha8iCJcU1wXNR6q4V8w"); // free
```